# Design note: the scope of PR Steward's changes

**Context.** A team is adopting PR Steward, the agent that works on open GitHub pull requests (public beta, Team and Enterprise plans). This note records which problems the agent takes on, so that authors and reviewers know what remains with them.

**Failing checks.** PR Steward attempts a fix when the cause is in code that the pull request touches. Suppose a pull request edits a parser and the parser's test breaks. That failure meets the condition. A failure caused by code that the pull request never changed does not meet it, so the team should plan to handle such failures another way.

**Merge conflicts.** The agent's approach is to merge the base branch into the pull request's branch and resolve the conflicts. As with checks, this is an attempt, and authors should look at the result.

**Review bot findings.** Two rules apply, depending on the bot:

| Source of the finding | What PR Steward works on |
|---|---|
| Code Review | Findings marked **Important** |
| Any other bot | Lint findings and bugs |

**Where the work happens.** PR Steward picks up the problem on GitHub, handles it in a cloud session, and reports through commits and replies on the pull request.

**Approvals and merges.** By design, PR Steward doesn't approve pull requests and doesn't merge them.

**Decision.** The team configures branch protection to require the approvals that it wants before anything merges, including on pull requests that contain commits from PR Steward.